**Go worker: is `MemorySyncInterval` of `-1` just "sync less often"?**

*Found `-1` in a teammate's config and guessed it means "only sync at the end".*

That value switches memory support off entirely. On an `EnvironmentWorker` for self-hosted Claude Managed Agents (beta), setting the sync interval to `-1` in Go, `None` in Python, or `null` in TypeScript means the worker neither downloads nor syncs memory stores.

A session that has stores attached still runs on such a worker, but without them, while its system prompt goes on describing them to the agent. Use the disabling value only on workers whose sessions attach no memory stores. If you want fewer syncs, set a longer interval than the 15-second default instead.